**My single-machine pilot of Claude Desktop with Claude for Government went well. Can I reuse that setup for our device management system, or do I start from scratch?**

You can reuse it. The configuration window you opened from the **Developer** menu has an **Export** menu that generates files for your management system. Two checks apply. First, confirm that **Trust bootstrap-delivered settings** under **Source** is off before you export, so the files don't include it. Second, before deploying a profile built from those files, verify that it sets the keys a fleet rollout needs: `bootstrapUrl`, `disableDeploymentModeChooser` set to `true`, and `deploymentMode` set to `3p`, which is required on Claude Desktop 4.16336.0 or later.